**Minutes: architecture board, item 3, hosting the Managed Agents service in-house**

*An illustrative record of one decision about Claude Managed Agents.*

**Request.** The tools team routes its model calls through the company's own model gateway and wants its agents to do the same.

**Does the need qualify?** The chair listed the two needs that call for self-hosted Managed Agents: keeping the storage of agents, sessions, and session history on your own infrastructure, or choosing the inference provider. The gateway falls under the second. A member noted that if the team had only wanted tools to run in-house, self-hosted sandboxes would have been the answer, with Anthropic running the service.

**Operating cost in effort.** The deployment would comprise one or more servers, their database, and the team's sandboxes, placed in the cloud account or the on-premise data center. The team would run and secure these and install every release itself.

**Security.** The duties that the self-hosted sandboxes security model gives to Anthropic would transfer to the team, among them securing the server, hosting memory stores, and detecting unusual usage. A proposal to separate two trust levels with two workspaces and two environments was rejected, since each trust level needs its own deployment under this option.

**Compatibility.** The team's server would have the same API as the hosted service, so the SDK, the `ant` CLI, and the rest of the Managed Agents documentation apply. Some features exist only on the hosted service.

**Outcome.** Approval waits until the team checks its required features against the differences from the hosted service.